`toolPolicy` for Claude Desktop's built-in Microsoft 365 connector changed for third-party (3P) deployments in v18.57950.1 (2026-12-08). An `allow` that names a tool that sends mail, changes events or posts in Teams began to count if device management or the Admin Console set it. Chat and Cowork on people's computers then did not ask, even if the `allow` had been set earlier. To keep approval for such a tool, use `ask`.